An infrastructure engineer at an insurance firm runs all of the company's model traffic through a cloud provider, and he does not want to set up a separate route just to send very long prompts. He asks whether the larger window reaches him where he already works.

Claude Sonnet 4's 1M token long context, announced by Anthropic on August 12, 2025, was offered in public beta in three places: natively on the Claude Developer Platform, in Amazon Bedrock, and on Google Cloud's Vertex AI. The Vertex AI availability was announced in an update dated August 26, 2025, two weeks after the original post. An engineer on Amazon's cloud would look to Bedrock, and one on Google's cloud would look to Vertex AI, bearing in mind that the feature was labeled a public beta.